Hours or minutes, down from the usual weeks or months, is how Anthropic describes the time needed for integration work under its specification for AI agents that operate lab and manufacturing devices. The comparison is Anthropic's own claim and appeared in the Claude changelog on Aug 27, 2026. It refers to the Model Hardware Standard (MHS), which was made available that day as a research preview with access by application.